**What does the `fallbacks` field actually do?**

*I inherited a codebase, and one request to `claude-sonnet-5-5` contains this line. Nobody left a comment.*

```json
"fallbacks": "default"
```

That line turns on server-side fallback. When a safety classifier refuses the request, the API itself retries it on a different model, so the retry happens on Anthropic's side rather than in your code. The value `"default"` lets the refusal's category choose the model and requires the `server-side-fallback-2026-07-01` beta. The alternative is a list of one to three entries that name models.

A retry isn't guaranteed. The refusal stands if its category is excluded from server-side fallback or has no recommended model you can access. The feature is in beta on the Claude API and Claude Models on Google Cloud (Anthropic managed).